An audit trail of Skill and Skill version creations and deletions on Claude Platform exists only for periods when the organization's Compliance API was turned on; gaps can't be filled afterward, which makes setup the first step. Whether an Agent Skills change came through a Developer API key, a CLI sign-in, or the Claude Console, the record appears in the Compliance API's Activity Feed.